**`mcpdo` commands for a session**

`mcpdo connect` opens a persistent connection to an MCP server, `mcpdo @my-server` followed by a method runs a call on it, and `mcpdo disconnect` closes it. This avoids reconnecting for each MCP Inspector `--cli` invocation.

```bash
mcpdo connect my-server
mcpdo @my-server tools/call --task start_job size:=large
mcpdo @my-server tools/call get_job_report
mcpdo @my-server logging/tail
mcpdo disconnect my-server
```

The `--task` call is task-augmented on a legacy connection and blocks until the task finishes. `logging/tail` is long-lived, and Ctrl-C stops it.